# Briefing: Reading Live Transcription Output in the Windows Zoom Meeting SDK

**Subject.** Two enums describe live transcription (automatic speech-to-text) in the Windows Zoom Meeting SDK. One gives the state of the service, and the other gives the kind of change that a message carries. This briefing follows the captions guide in the Zoom plugin of anthropics/knowledge-work-plugins.

**Service state.** The listener method `onLiveTranscriptionStatus()` is called when the status changes, and it receives an `SDKLiveTranscriptionStatus`. The numbering jumps from 2 to 10.

```cpp
enum SDKLiveTranscriptionStatus {
    SDK_LiveTranscription_Status_Stop = 0,    // Not running
    SDK_LiveTranscription_Status_Start = 1,   // Running
    SDK_LiveTranscription_Status_User_Sub = 2, // User subscribed
    SDK_LiveTranscription_Status_Connecting = 10  // Connecting
};
```

**Message type.** The operation types cover adding text, updating it, deleting it and completing a sentence, along with the values `None` and `NotSupported`.

```cpp
enum SDKLiveTranscriptionOperationType {
    SDK_LiveTranscription_OperationType_None = 0,
    SDK_LiveTranscription_OperationType_Add,      // New text added
    SDK_LiveTranscription_OperationType_Update,   // Text updated
    SDK_LiveTranscription_OperationType_Delete,   // Text deleted
    SDK_LiveTranscription_OperationType_Complete, // Sentence complete
    SDK_LiveTranscription_OperationType_NotSupported
};
```

**Rule for final text.** The guide marks one instruction as important: only `SDK_LiveTranscription_OperationType_Complete` should be processed as final transcription text. The other types represent partial or streaming results. Its suggested filter is `GetMessageOperationType() == Complete`, which keeps streaming updates out.

**Encoding.** Text that passes the filter still needs one step before it is shown. Caption text has the wide-string type `zchar_t*`, so the guide advises a conversion to UTF-8 for display.